**Q: I'm a little nervous about pointing Claude at live outages on day one. What's a gentle way to find out whether claude-tag-oncall is reading the right things?**

Begin with the handoff, the report made when an oncall rotation changes. The claude-tag-oncall README recommends running it by hand once at the end of a rotation by asking @Claude to "run the oncall handoff". The outgoing oncall corrects the report, and the incoming oncall asks questions in the thread. The README's reasoning is that this is low risk and shows quickly whether Claude is reading the right sources. After that, the team asks @Claude to schedule it, for example "run the handoff every Monday 09:00", so that it runs by itself at every rotation change.